Five vendor proposals for an analytics tool need to become a head-to-head comparison and a short recommendation for a director. In this example from Anthropic's product guide, a finance analyst asks Claude Cowork to extract price, implementation timeline, what's included, what's extra, SLAs and references from each PDF. The deliverables are a written rationale and an .xlsx file in which each option gets a row and each criterion a column. If a proposal says nothing on a criterion, Anthropic states that Claude Cowork points this out instead of guessing.